**Smaller worktrees for a large monorepo in Claude Code**

*Our monorepo is enormous. When I start `claude --worktree`, I only care about two or three directories. Can I avoid checking out everything?*

Use the `worktree.sparsePaths` setting. Claude Code added it in version 2.1.76 on March 14, 2026, specifically for `claude --worktree` in large monorepos. It checks out only the directories you need, and it does so through git sparse-checkout.

Version 2.1.76 also improved `--worktree` startup performance by reading git refs directly and skipping a redundant `git fetch` when the remote branch is already available locally. If you aren't sure that your installation includes these changes, `claude --version` prints the installed release.